**Does Anthropic's tutorial get into realistic industry prompts, or just isolated techniques?**

Chapter 9 of Anthropic's Prompt Engineering Interactive Tutorial is devoted to that. Titled Building Complex Prompts (Industry Use Cases), it covers building complex prompts from scratch for a chatbot and then complex prompts for legal services. Two parts are marked as exercises: one on complex prompts for financial services and one on complex prompts for coding. The chapter ends with a part called Congratulations & Next Steps. It is the last of the 9 chapters in the course, which is in the anthropics/courses GitHub repository.